A technology reporter is assembling a timeline of which language models became available in which coding tools, and she needs to know when one assistant's users first got access to Anthropic's models and whether access depended on paying. For Cody, the AI coding assistant that Sourcegraph introduced in 2023, Anthropic's case study gives two milestones. First, Cody allowed developers to select Claude as the large language model powering its features from its initial release. Second, in 2024 Sourcegraph made the entire Claude 3 model family accessible to developers on every Cody plan. That family consists of three models: Haiku, Sonnet and Opus. Her timeline can therefore record Claude as an option from Cody's first release, and 2024 as the year the case study gives for the full Claude 3 family reaching every plan.